**Dropping a CAD backend that was never wired up**

A second CAD backend was once an allowed value of the `cad_backend` field in the claude-for-manufacturing plugin's variant manifests, yet it was never wired up. On 2026-10-13 it was taken off the list, with every other part of the format left as it was. Version 2 manifests may still name it, and `trade-study-report` reads those by the rules for missing behavior that the contract sets for its consumer. The revision that made this removal is version 3 of the variant manifest contract.